`client.messages.create` in the Anthropic Python SDK takes a `thinking` argument, and rolling a Claude Sonnet 4.6 call back from adaptive thinking to extended thinking means giving that argument a fixed budget again:

```python
response = client.messages.create(
    model="claude-sonnet-4-6",
    max_tokens=16000,
    thinking={"type": "enabled", "budget_tokens": 10000},
    messages=[{"role": "user", "content": prompt}],
)
```

Extended thinking is deprecated on Claude Sonnet 4.6, but the request works. Make the edit between turns of the conversation. Its price is a single prompt cache miss, on the first request sent with the restored budget.